A home automation hobbyist is tired of giving her devices bare on and off commands, and her partner would like to keep a diary by talking. The ElevenLabs <> Claude cookbook in the anthropics/claude-cookbooks repository lists a project idea for each of them, meant for builders who are already comfortable with its voice assistant.

The Voice-Activated Smart Home is a natural conversation interface for controlling home devices. In place of simple on/off commands, she could ask complex questions such as "Is it cold enough to turn on the heater?"

The Personal Voice Journal is a daily journal kept by speaking one's thoughts. The cookbook says Claude can organize the entries by theme, track the speaker's mood over time, and surface relevant past entries when they are needed.